`setVideoParams` and `setAudioParams` configure the video and audio that a client of Zoom's `@zoom/rtms` SDK receives over RTMS, and their order matters. The partner-built Zoom plugin's RTMS SDK quickstart (anthropics/knowledge-work-plugins) lists "Video params ignored" as a common issue, and its solution is to call `setVideoParams` before `setAudioParams`.

```javascript
client.setVideoParams({ contentType: 3, codec: 7, resolution: 2, fps: 25, dataOpt: 3 });
client.setAudioParams({
  contentType: 2, codec: 4, sampleRate: 3, channel: 2,
  dataOpt: 2, duration: 20, frameSize: 960
});
client.join(payload);
```